**The life of a group in the Claude Enterprise Admin API**

A group in Claude Enterprise (claude.ai) is a named set of people that can have roles attached, and its members receive the permissions of those roles. The group endpoints exist only for Claude Enterprise organizations, not for Claude Console, and they are called with an Enterprise Admin API key. The Python SDK exposes them under `client.beta.organization.rbac_groups`.

A group starts with `POST /v1/organizations/rbac_groups`. The request supplies a `name` of 1 to 255 characters, and the new group has neither roles nor members. The response is an object of `type` `"rbac_group"` holding an `id` that begins with `rbac_group_`, the `name`, `source_type` set to `"direct"`, an empty `role_ids` array, and the timestamps `created_at` and `updated_at`.

Given that ID, `GET /v1/organizations/rbac_groups/{rbac_group_id}` fetches the single group. A `POST` to the same path updates it, though `name` is the one field that can change this way. A `DELETE` to the path ends the group, and the reply carries the `id` with `type` `"rbac_group_deleted"`.

```python
client = anthropic.Anthropic()

group = client.beta.organization.rbac_groups.create(name="Engineering")

fetched = client.beta.organization.rbac_groups.retrieve(group.id)
print(fetched.id, fetched.name, fetched.source_type)

client.beta.organization.rbac_groups.update(group.id, name="Platform Engineering")

deleted = client.beta.organization.rbac_groups.delete(group.id)
print(deleted.id)
```

Scopes follow the kind of operation. Retrieval needs `read:rbac_groups`, while creating, renaming and deleting each need `write:rbac_groups`. The script above therefore requires a key that can both read and write groups.